**When the XLSX library is missing during a TRES contact import**

```
python3 -m venv .venv && .venv/bin/pip install openpyxl==3.1.5
```

This command creates a Python virtual environment in `.venv` and installs version 3.1.5 of openpyxl into it. A user importing an XLSX workbook of contacts into TRES Finance is asked to run it when openpyxl is not installed, and the import halts at that point. The instruction to stop and display it comes from tres-import-contacts, the TRES Finance plugin skill for Claude Code that parses XLSX files with `openpyxl==3.1.5`.